**Q: I'm fairly new to the Claude API and I like seeing exactly what my app does. If a model declines a request mid-chat, can I write the recovery logic myself? And which model should get the next message?**

Yes, retrying on another model from your own code is one way to handle a refused request on Claude Platform. The pattern has three steps. First, your code detects the refusal. Second, it sends the request to a second model. Third, it keeps the conversation on that second model, so the next message goes there as well.

If the original request used fast mode (`speed: "fast"`), delete `speed` to retry at standard speed.

Anthropic's example of this pattern, "Retrying a refused request on another model", is at https://platform.claude.com/docs/en/build-with-claude/refusals-and-fallback/examples/retrying-a-refused-request-on-another-model.